Several buyers at a retail chain have recurring jobs in Claude Desktop that run every morning. Their administrator is moving the fleet to the Enterprise Admin Console and doesn't want any of those jobs starting in a mode the buyer wasn't asked about.

Migrated scheduled tasks can do exactly that. A scheduled task that was turned on and arrives on **Auto** starts in Auto mode at its next scheduled time, and Claude Desktop doesn't ask the user first.

To prevent it, he acts before users sign in. He turns off **Allow Auto mode** (the `autoModeEnabled` setting) on the **Capabilities** page under **Organization settings > Desktop 3P**, and also in any permission policy that turns it on. The change is broad: it turns Auto mode off for every session and task, and not only for the migrated ones.